Streaming input to Claude Code from the Python Agent SDK means handing `query()` an async iterable of dicts, while a plain string covers the ordinary case. Both go in the `prompt` parameter. Configuration belongs in `options`, which can be left out, since the SDK then falls back to `ClaudeAgentOptions()`. Customizing how the SDK communicates with the CLI process is the job of a `Transport` passed as `transport`, also optional.

```python
# inside async def main(), run with asyncio.run(main())
async for message in query(prompt="Create a Python web server", options=None):
    print(message)
```